An M&A decision and ongoing portfolio monitoring call for different emphasis in a peer comparison, and an emerging SaaS startup is measured with different metrics than a big tech mega-cap. For well-known companies, background may be trimmed in favor of delta analysis. Sector metrics belong in the sheet early; in tech, examples are cloud ARR, enterprise customers and developer ecosystem. These adjustments are what comps-analysis, Anthropic's comparable company analysis skill in anthropics/financial-services, asks Claude to make.